Prompt engineering techniques for text also apply to Claude's image analysis, and they can improve its accuracy dramatically. The Claude Academy course on Claude with Google Cloud's Vertex AI names three of them. One is providing detailed guidelines and analysis steps. Another is using one-shot or multi-shot examples, meaning one or several worked examples included in the prompt. The third is breaking a complex task into smaller steps.